Anthropic labels Claude Mythos 5 in two ways. Its tagline reads "most capable model for cybersecurity and biology research", which names the fields that the model is positioned for. Its access marking reads "Verification required", which means that only organizations verified through Anthropic's verification programs can use it. The tagline describes capability, while the marking states who is allowed to call the model.